Some rows in a job board's database stayed blank after Claude normalized thousands of postings in bulk. The Go importer assumed that every item had worked and gave no hint of what happened to the others.

Each result from the Message Batches API on Claude Platform has one of four outcomes. In the Go SDK, a type switch on `result.Result.AsAny()` tells them apart, where `result` is an item from `client.Messages.Batches.ResultsStreaming`:

```go
switch r := result.Result.AsAny().(type) {
case anthropic.MessageBatchSucceededResult:
    fmt.Printf("[%s] %d blocks\n", result.CustomID, len(r.Message.Content))
case anthropic.MessageBatchErroredResult:
    fmt.Printf("[%s] %s\n", result.CustomID, r.Error.Error.Type)
case anthropic.MessageBatchCanceledResult:
    fmt.Printf("[%s] canceled\n", result.CustomID)
case anthropic.MessageBatchExpiredResult:
    fmt.Printf("[%s] expired - resubmit\n", result.CustomID)
}
```

The succeeded case holds the message, and the errored case holds the API error. An expired request needs to be resubmitted, so the importer can gather those `CustomID` values for another batch.